**Q: A new developer asked me for credentials to our self-hosted Claude Managed Agents deployment. Do I just send over the server API key?**

Don't. The server API key reaches every environment in the deployment, and it should be kept for administrators. For everyone else, turn on single sign-on and map your identity provider's groups to the `developer` or `user` role. Your new colleague then calls the server with their own token, and the role of their group limits those requests.

Roles keep callers apart within a deployment, but they don't confine a caller to one environment: anyone with a role can run sessions in all of them. Callers at different trust levels need separate deployments.